**Best first AI pilots for life sciences, per Anthropic?**

Anthropic's "Enterprise AI Transformation Guide for Life Sciences" names three strong first projects:

1. Scientific documentation and regulatory report generation
2. Research synthesis and literature review
3. Clinical trial protocol analysis

The guide offers all three as lower-risk, high-value starting points. Documentation speeds up existing workflows without altering scientific judgment. Literature review stays assistive and fully reviewable. Protocol analysis is low-risk because a human validates every finding. These projects are meant to build capability and trust before a company takes on more complex scientific decision support.